Much of what matters in a slide deck sits inside charts and graphs, which makes plain text extraction a weak way to prepare a deck for a language model. Text can be pulled out with a package like PyPDF, yet the model is then often left without access to the information required to answer. For this reason a Claude Cookbook recipe from March 3, 2024 suggests sending the deck to the Claude API as a PDF instead, as its examples do with `claude-sonnet-5-5`. The feature that makes this work is called PDF support.